Workload authorization grants (WAG), the Claude Managed Agents feature that lets an agent call an MCP server under its own identity, are in beta on the Claude API. Requests carry the beta header value `managed-agents-2026-04-01`:

```
anthropic-beta: managed-agents-2026-04-01
```

Availability is by request only. An organization asks for access through the form at https://claude.com/form/workload-authorization-grants, and having that access is a prerequisite for setting up WAG.